**When a Managed Agents domain list blocks a site, I assumed both web tools throw an error. I only see errors from fetch. Is search ignoring my list?**

Search is honoring it. The two tools handle a disallowed site differently in Claude Managed Agents. A domain list is the `allowed_domains` or `blocked_domains` value on a tool's config entry, and `web_search` simply leaves out any results that its list does not permit.

`web_fetch` targets a specific URL, and when its list excludes that URL, the agent gets an error result back. You can spot this in the `agent.tool_result` event: `is_error: true` is set, and the content names the error code `url_not_allowed`. Look for that code when tracing refused fetches. For searches, the effect is that the excluded results are missing.